Scaling an AI app for a growing audience brings complexity and cost, and Anthropic set out to let developers iterate faster without worrying about either. Its answer was a way to build interactive AI-powered apps, host them, and share them, all from inside the Claude app. The announcement appeared on July 25, 2025, under the title "Build and share AI-powered apps with Claude."